**Q: The plugin install failure in Claude Code shows one line of git output and cuts off. Where's the rest of the error?**

The `/plugin` failure summary in Claude Code keeps only the first line of some reasons, and git's output after a failed clone is one of them. You can tell a reason was shortened because the summary ends with `Installing a plugin from its details (Enter) in /plugin shows its full error.`

To read the whole thing:

1. Run `/plugin` in your session.
2. Select the plugin on the **Discover** tab.
3. Press **Enter** and install it from its details.

If the install fails again there, the details view displays the complete error instead of the first line alone.